**Worked Example: Correcting the Memory Limit for checkout-svc**

This example follows `managed_agents/example_data/sre/runbooks/oom.md`, a sample runbook for "OOMKilled / OutOfMemoryError" incidents in Kubernetes. Anthropic supplies it as example SRE (site reliability engineering) data for the Claude Managed Agents cookbooks in its claude-cookbooks GitHub repository. Assume the kill has already been confirmed as an out-of-memory kill by the kubelet, and that the affected service is checkout-svc, the one service the runbook names.

**Find the limit.** Deployment manifests follow this path pattern:

```
infra/k8s/<service>-deploy.yaml
```

With the checkout-svc manifest open, the responder reads the container's memory limit at this field:

```
spec.template.spec.containers[].resources.limits.memory
```

**Compare it with the working set.** The runbook measures the limit against the service's documented working set, meaning the memory the service is documented to need. For checkout-svc that is ~400Mi after the pricing cache warms. If the manifest's limit is below that figure, the responder raises it, and the runbook gives 512Mi as the standard next tier.

**Check the request.** The value of `requests.memory` has to stay at or below the new limit. With the limit set to 512Mi, the request can be 512Mi or less.

**Deliver the change.** The responder opens a pull request against the infra repo containing the corrected limit. The runbook forbids hot-patching the live deployment, so the running deployment is not edited directly.